# Anatomy of a system prompt: a Claude agent that traces a performance regression

An agent hunting for the commit that slowed a service needs instructions on how to investigate and, sometimes, on when to hand work off. Three layers cover this.

**Layer 1: tool definitions.** A subagent is a specialized helper to which Claude delegates part of a task. Claude's latest models spot useful delegation and act on it unprompted, so a clearly described subagent tool is the only requirement.

**Layer 2: method.** Anthropic's sample prompt for complex research fits a regression hunt, where several causes are plausible at first:

```text
Search for this information in a structured way. As you gather data, develop several
competing hypotheses. Track your confidence levels in your progress notes to improve
calibration. Regularly self-critique your approach and plan. Update a hypothesis tree or
research notes file to persist information and provide transparency. Break down this
complex research task systematically.
```

Here the hypothesis tree might hold a slow query, a cache change and a dependency upgrade, each with a confidence level.

**Layer 3: a brake, added only if needed.** Claude Opus 4.6 leans strongly toward subagents and might launch one to explore code when a single grep call would be quicker and enough. Claude Opus 5 also delegates more readily than prior models. If you observe excess delegation, add:

```text
Use subagents when tasks can run in parallel, require isolated context, or involve
independent workstreams that don't need to share state. For simple tasks, sequential
operations, single-file edits, or tasks where you need to maintain context across steps,
work directly rather than delegating.
```

Under that guidance, profiling three unrelated services at once suits subagents. Following one request through its call chain stays with the main agent, because each step depends on context from the last.